`allowManagedPermissionRulesOnly` is a managed setting that an organization can set for Claude Code. Version 2.1.305 changed how it affects plugins that Claude Desktop mounts by path: when the organization's managed settings set it, those plugins no longer keep their `allowed-tools`. The change is listed in the Claude Code changelog for that release.